To reach Claude Platform on AWS from TypeScript, a project installs one package and tells the client which workspace to use.

```bash
npm install @anthropic-ai/aws-sdk
```

The workspace can be stated in code, by handing `workspaceId` to the constructor, or left to the environment, by setting `ANTHROPIC_AWS_WORKSPACE_ID`. The class that accepts either form is `AnthropicAws`, part of the Anthropic TypeScript SDK's platform integrations. Teams planning around it should note its status: this client is offered in beta.